Slack delivers mention text in the form `<@BOTID> question`, so a bot has to drop the prefix before passing the question to an agent. The Claude Cookbook's data analyst bot, built in Python on Claude Managed Agents, does this with `event["text"].split(">", 1)[-1].strip()`. It picks the thread to reply in with `event.get("thread_ts") or event["ts"]`. For data it takes only the first attached file, if any, using `(event.get("files") or [None])[0]`. These steps all sit in its `app_mention` handler, `on_mention`.